**Worked example: a Zoom chatbot form with a date, a number and a note**

Suppose a developer wants a Zoom chatbot to ask a user for three things: a date, a headcount and a short note. The team-chat skill of the partner-built Zoom plugin for Claude, found in the anthropics/knowledge-work-plugins repository on GitHub, gives a three-step pattern for the Zoom Chatbot API that fits this case. It rests on the fact that a card can hold a form for gathering user input, and that whatever the user submits reaches the application by webhook, an event notification sent to the developer's server.

1. **Send the card.** The bot posts a card with form fields, here one each for the date, the headcount and the note.
2. **Receive the submission.** After the user submits the form, the application gets the `chat_message.submit` webhook.
3. **Validate and respond.** The application checks the inputs and then answers with an updated card or a confirmation message.

The skill's two pitfalls apply directly to the three fields. Dates and numbers are the types it names as always needing server-side validation, so the server checks that the first value is a date and that the headcount is a number. The note is submitted text, which the skill says should be treated as untrusted input.

For the reply, the pattern leaves the developer two options. This bot could answer with a confirmation message, or it could return an updated card instead.